A marketing-automation company hand-maintains keyword rules that choose which of its several hundred connectors to show the model on each request. The rules are brittle, and the team wants costs to stay level as the catalog grows.

Tool search on the Claude API fits this case. The agent's core tools stay loaded, and the extra ones are marked `defer_loading` so that they sit behind tool search instead of having every definition loaded.

Anthropic tried this on a 20-issue triage job on Claude Sonnet 5 with prompt caching on. The run cost stayed between $0.55 and $0.56 at every catalog size from 7 to 502 tools. At 502 tools that was 45% below the $1.02 cost of loading everything. Every run got 15 to 18 of 20 issues right, with or without tool search. No run actually needed a catalog tool, so the team should test connector discovery itself.